# Side by side: 0.18.0 habits and their replacements in self-hosted Claude Managed Agents 0.20.0

The table pairs something that a team may have done on 0.18.0 with what release 0.20.0 changed and the practice to adopt.

| Habit | What 0.20.0 changed | New practice |
| --- | --- | --- |
| Putting a page address in the system prompt for `web_fetch` to load | The tool was restricted to URLs from certain sources and refuses others | Send such a URL in a user message |
| Giving an agent and its subagent different skills under one `name` | Session creation started failing | Remove one skill or rename it |
| Running `find-message` in the old admin CLI | The command began to fail | Use `cma-server-admin` from the new archive |
| Waiting for `session.status_idle` after every answer to a tool call | A repeated answer might produce no idle event | Don't wait after answering a call that is already closed |
| Relying on turns to end at 500 model replies | The stop was removed for turns that call sandbox or custom tools | Give each unattended session a session budget |

Two rows need a closer reading. A repeated answer is an approval, a denial, or a result sent for a tool call that has already closed. All three kinds are affected, so retry logic that resends an answer should continue without expecting the event.

The budget row matters because an affected turn can now run without a limit. State the budget's amount in cents: "500" is $5, and a $20 cap is "2000".